Priya maintains a set of reusable instructions that her data team loads into Claude Code as skills. One of them describes how to audit a spreadsheet import, and she would like its text to mention how hard the session is currently set to work, without typing in a fixed value that goes stale whenever a colleague changes the setting.

Since Claude Code 2.1.120, a skill can reference the current effort level directly. The author writes `${CLAUDE_EFFORT}` in the skill's content, at the point where the level should be referred to. Priya adds one line to her audit skill:

```
The current effort level is ${CLAUDE_EFFORT}.
```

Because the reference points at the current level, she does not have to hard-code one. The exact form is a dollar sign, curly braces and the name `CLAUDE_EFFORT`.